# Exercise: interpret the token and cost fields of an idle session

The excerpt below comes from a session object in Claude Managed Agents (beta, header `managed-agents-2026-04-01`). Some `usage` fields are omitted, namely `active_seconds` and `server_tool_use`.

```json
{
  "status": "idle",
  "usage": {
    "input_tokens": 1800,
    "output_tokens": 950,
    "cache_read_input_tokens": 41000,
    "cache_creation": {
      "ephemeral_5m_input_tokens": 6000,
      "ephemeral_1h_input_tokens": 0
    },
    "list_cost": { "amount": "64", "currency": "USD" }
  }
}
```

**Questions**

1. Do these numbers describe the last turn or the whole session?
2. Why is `input_tokens` so much smaller than `cache_read_input_tokens`?
3. What does the `6000` record?
4. How many dollars is the list cost?
5. Is this a good moment to read the totals?

**Answers**

1. They describe the whole session. The `usage` field is cumulative, and `input_tokens` and `output_tokens` span all model calls.
2. `input_tokens` counts uncached input only. The 41,000 tokens read from the prompt cache are reported separately. Cache entries have a 5-minute time to live (TTL) by default, so back-to-back turns inside that window benefit from cache reads, which lower per-token cost. The price of a cache read differs by model, so no single rate applies.
3. It records cache-creation tokens with the 5-minute lifetime. The 1-hour lifetime has its own counter, which is zero here.
4. The list cost is $0.64. The `amount` is a whole number of cents stored as a string, and it prices consumption at public list rates.
5. Yes. Fetching a session after it goes idle returns the latest totals.